**Conditions on a lawyer's use of generative AI**

Lawyers may use generative AI, but they must verify before relying on it, supervise its outputs, keep confidentiality, be competent in the technology, and talk with clients about AI use where appropriate. That is how the README of the Claude for Law School Clinics plugin, in Anthropic's claude-for-legal repository, summarizes the ethical framework that the plugin works within. The framework it names is ABA Formal Opinion 512, dated 2024.